A solutions architect has been asked to explain, at a planning meeting, which basic pieces his team would work with if it built an AI agent on Anthropic's platform. He wants a short list that he can write on a whiteboard, plus somewhere to send the developers who need practice.

The list for Claude Managed Agents has three entries. Its core resources are the agent, the environment and the session. For practice, Anthropic offers the on-demand webinar "How to ship and scale agents with Claude Managed Agents", whose stated learning goal is how to build and ship a production-grade agent with those three resources. It suits his developers because it is hands-on: they define an Agent, an Environment and a Session themselves while building an incident-investigator agent on their own laptops.